**Briefing: how `modernize-verify` ends, by verdict**

`/code-modernization:modernize-verify` is the command in the Code Modernization plugin for Claude Code that independently re-checks modernized code against the legacy system. Its closing instructions have one step common to every run and then split according to the verdict. Here `$system` stands for the system's name.

*Every run.* Claude rebuilds the report before naming the next step:

```
python3 "${CLAUDE_PLUGIN_ROOT}/scripts/build_report.py" $system
```

A failure of this script does not stop the command, and neither does the absence of `python3`. Because the report exists only for convenience, Claude notes the problem in one line and carries on.

*A PROVEN module.* The verdict counts as evidence and does not amount to approval. Approval comes when a named person signs `analysis/$system/VERIFICATION.md`. From there the team takes up the brief's next module or runs `/code-modernization:modernize-harden $system`.

*A PARTLY PROVEN or NOT PROVEN module.* Each verdict arrives with reasons, and Claude converts them one at a time, keeping their order, into commands for the user. Two of those reasons lead to `/code-modernization:modernize-uplift $system`, the command for a same-stack uplift (a move to a newer version of the same technology). If the baseline was typed by hand, the uplift command measures it again in its Step 4. If a silent delta has no test that names it, the uplift command is where it receives a characterization test.